Before recommending anything to the firm's partners, an operations manager at a wealth management firm has to answer one question: if the advisors connect Claude to their client information through a marketplace plugin, what kinds of information would Claude be able to reach?

For Zocks, the Claude marketplace listing gives the answer. Zocks connects Claude to the client data that financial advisors rely on. The listing says this includes conversation intelligence, meeting insights, and the goals, concerns and planning opportunities captured across every client interaction. The examples center on what comes out of talking with clients: what they want, what worries them and where planning work might follow. The manager can report those categories to the partners as the ones the Zocks listing names, noting that the listing introduces them with the word "including."